Holding `delete:compliance_user_data`, an Enterprise Admin API key can delete chats, files, projects, project documents, and code artifacts, a category that includes Claude Docs documents. One exception matters: deleting a chat removes the chat's other artifacts and leaves its code artifacts in place. The scope depends on the Compliance API being on in Claude Enterprise, and it doesn't cover read endpoints.